**The token endpoint says `the client is not registered for this grant`. I'm setting up linked billing for the first time and have no idea what's unregistered.**

That `error_description` comes with `unauthorized_client` during the code exchange in Claude Platform OAuth linked billing (beta), and it means your app has no operator service account. Choose one in the Claude Console.

Two workspace problems give the same `unauthorized_client` error, with a description that names the problem:

- The app needs a default workspace that isn't archived.
- The operator service account must be a member of that workspace. If it isn't, choose a workspace it belongs to, such as the built-in one named **Default**.

After fixing the setup, exchange the same code again; the refusal doesn't consume it, and it lasts 5 minutes.